**The memory update endpoint**

`POST /v1/memory_stores/{memory_store_id}/memories/{memory_id}` modifies an existing memory in a Claude Managed Agents memory store, the beta feature for carrying agent information across sessions. The memory is selected by ID. An update can set new `content`, a new `path` (which renames the memory), or both together. The Python SDK method is `client.beta.memory_stores.memories.update()`; this example changes both fields of the memory `mem` in `store`:

```python
client.beta.memory_stores.memories.update(
    mem.id,
    memory_store_id=store.id,
    content="CORRECTED: Always use 2-space indentation.",
    path="/archive/2026_q1_formatting.md",
)
```